# Worked Example: A Training-by-Default Clause

This example follows one conflict through the `/vendor-ai-review` skill of the ai-governance-legal plugin (anthropics/claude-for-legal). The skill is invoked like this:

```
/ai-governance-legal:vendor-ai-review openai-enterprise-agreement.pdf
```

Suppose a review, of any vendor's agreement, turns up a mismatch that the skill names as common: the company's AI policy prohibits vendor training on its data, and the vendor's terms permit it by default.

**Identify the fix.** The skill says the contract needs an explicit prohibition or an opt-out confirmation.

**Choose the size of the edit.** Claude is told to make the smallest change that reaches the playbook position, which is the team's recorded stance on the term. A word comes before a phrase, as in "twelve (12)" becoming "twenty-four (24)". A phrase comes before a sentence, as in "paid by the Buyer" becoming "paid and payable by the Buyer". Splitting a compound condition with "(a)" and "(b)" comes before replacing the sentence, and a new sentence comes before a new clause. If an inserted phrase secures the prohibition, the rest of the clause stays. The skill treats a redline as a negotiation artifact: rewriting everything is aggressive, forces a full re-read and discards acceptable drafting, while a narrow edit shows a specific ask and is quicker to accept.

**Place it in the report.** The edit goes under Recommended redlines as a draft that counsel reviews before it is sent externally. If the issue is critical and no fallback exists, it is flagged for escalation with no proposed language.

**Plan for refusal.** When the issue is rated 🔴 (critical) or 🟠 (significant), "If they won't move" lists the playbook fallback or "escalate — outside fallback", with routing per the escalation table.